**Sending a user's message while a tool is still busy**

A user types a follow-up while a slow deploy tool is running. In a Claude Managed Agents (beta) session with async tools, the client forwards that message at once instead of holding it until every call has an answer. The client should also be ready for work to resume unprompted, since partial answers, or none at all, can be followed by the thread going `running`. Both points apply at the state that older clients treated as a full stop, `requires_action`.